Some test runners write no report file, yet their results can still be picked up from a test command run inside the module's directory during the session, whether that is Maven, Gradle, pytest, Jest, dotnet, go, cargo, rspec, phpunit or another. When reports do exist, they are the ones read: `.modernize/test-report.json`, a Visual Studio `.trx` file, or JUnit XML in its usual locations. With these two routes the code-modernization plugin's live progress pane supports any test runner.